A bakery owner had been chatting with Claude about seasonal pricing when she realized she wanted the whole thing turned into a proper piece of work. She remembered that larger jobs used to belong to a separate part of the app and wondered whether she had to leave the conversation to get there.

Anthropic's Claude changelog answers this with an entry titled "Claude Cowork and chat are now one Claude." Cowork was the mode for handing Claude bigger tasks, and chat was the ordinary conversation. Anthropic says that everything Cowork does is now available from any conversation, so she can make the larger request in the chat she already has open. The change was announced as rolling out to Pro, Max, and Ultra plans first, with Team and Free plans following.